# Decision guide: responding to `memory_path_conflict_error`

In the beta Memories API for Claude Managed Agents, a create or rename request can fail with HTTP status 409 and the error type `memory_path_conflict_error`, meaning another memory's path stands in the way. The following questions lead to the right response.

**Which fields should the code read?**
Rely on `conflicting_path` and `conflicting_memory_id`, not on `message`. All three are optional strings on the object `BetaManagedAgentsMemoryPathConflictErrorObject`.

**Is `conflicting_memory_id` empty?**
The field normally holds the ID of the memory that blocked the write, in the form `mem_...`. An empty string means that the blocking memory can't be identified. Retry the request in that case.

**What does `conflicting_path` hold?**
It names the path that blocked the write. That can be the path you requested, or the path of a memory that is an ancestor or descendant of it. A request for `/notes`, for example, can be blocked by a memory at `/notes/todo.md`.

**Do you need the path for a different memory?**
Free it first. Either rename or delete the memory that `conflicting_memory_id` references, then retry the original request.

**Was the aim to change the existing memory?**
Then a new memory isn't needed. Update the memory that `conflicting_memory_id` references instead of creating another one.

In short, an empty ID calls for a retry, a known ID with a path you still want calls for a rename or delete followed by a retry, and a known ID for a memory you meant to change calls for an update.